**Q: Our Zoom Cobrowse integration was perfect on my laptop and broke in production, and separately, sessions die when someone refreshes the page. What do I check?**

Both symptoms appear in the fast decision tree of the Cobrowse preflight runbook, part of the partner-built Zoom plugin in the anthropics/knowledge-work-plugins repository. When an integration works locally but fails in production, check HTTPS, CSP/CORS and reverse proxy pathing. HTTPS is required except for loopback/local development, and your Content Security Policy and cross-origin settings must allow Zoom domains. When a session drops on refresh, check the reconnection window and the browser's privacy and cookie settings, since third-party cookie and privacy settings can affect reconnect behavior.